Nothing in a repository should be edited by an eval-driven improvement loop until its owner has answered three questions: what is in play, who makes the edits, and how the rounds will proceed. For hill-climbing a Claude-powered app (repeating eval runs, failure reading and code changes until the score stops moving or the budget runs out), the answers take the form of a scope table, a choice of who applies changes, and a brief approach paragraph. Together they make up the plan approved at the start.